Work on Contentful entries and assets from Claude is covered by a group of named tools. Two archive items (`archive_entry`, `archive_asset`), two delete them (`delete_entry`, `delete_asset`), and the group also contains `create_entry`, `append_entry_field` and `create_upload_session`. All seven appear among the tools on the Claude marketplace page for the plugin called Contentful MCP.